A Claude Code dynamic workflow can schedule over 25 agents with no size flag on its progress line, and two settings can explain it. With ultracode turned on, the session has already accepted large runs, so the flag is suppressed. Alternatively, you may have picked a size guideline, the target agent count for workflows, whose number now serves as the threshold. Leaving the built-in default guideline in place holds the threshold at 25. The flag these settings affect is the `Large workflow` warning.